`session.status_terminated` is one of two exit conditions for a Claude Managed Agents stream consumer; the other is a `session.status_idle` event whose `stop_reason.type` is not `requires_action`. In this TypeScript loop, `stream` is the session's event stream and `handle` is the application's own function:

```ts
for await (const event of stream) {
  handle(event)
  if (event.type === 'session.status_terminated') break
  if (event.type === 'session.status_idle') {
    if (event.stop_reason.type === 'requires_action') continue
    break
  }
}
```

`handle(event)` runs on every event ahead of the checks. A client that intends to change or remove the budget can stay on `budget_reached`, and a self-hosted `requires_action` idle with nothing to answer must not be waited on forever.